The async tool loop tutorial from Anthropic, which builds a Claude Messages API loop that runs a slow tool in the background, has a short list of requirements. It needs the latest version of the SDK and a credential that the SDK can find. Developers on their own computer get that credential by signing in with the CLI. The C# program adds one more requirement, .NET 9 or later.